A high school history teacher learned to put his key requests at the top and bottom of long prompts for Claude, and he now does it every time he builds a unit plan. He wonders whether that trick is all there is to learn about arranging a prompt.

Placing key instructions at the beginning and end of the context is the starting point, not the ceiling. More sophisticated structuring considers where in the context window each piece of information sits, what to include versus cut, and how to keep critical instructions from sliding into the dead zone, the middle region that large language models weight less heavily. For a unit plan, he might drop readings that don't bear on the task and check where the learning goals landed. The goal throughout is to make it obvious to Claude what he actually needs.